Hackathon season at a paint-color recommendation company brings a burst of new Claude workspaces. The platform owner posts reminders in chat asking everyone to select the company's Amazon S3 bucket, and some people miss them.

Enterprise Frontier Safeguards (EFS, in beta) offers a firmer option. Its customer-owned storage keeps a workspace's Sealed Safety Data in a bucket in your own cloud account, and an organization can use a policy for new workspaces to require that storage for every new workspace that keeps Sealed Safety Data. The requirement then comes from the policy instead of from each creator's memory. Each workspace's change still takes time to apply. Where other workspaces already send data to the bucket, new objects don't confirm it, so ask your Anthropic account team before sending real traffic.